**The Claude Cookbook custom skills notebook patches a skill script by inserting text. What happens if the spot it's looking for isn't there anymore?**

Nothing gets written. The Python code searches for the insertion point with `content.find(...)`, which returns `-1` when there is no match. The file is saved only when the result is something other than `-1`. If the search fails, the notebook prints a warning that the file structure may have changed, and `interpret_ratios.py` stays as it was.

```python
# marker: text that ends the BENCHMARKS dict
insert_pos = content.find(marker)
if insert_pos != -1:
    new_content = content[:insert_pos] + healthcare_benchmarks + content[insert_pos:]
    with open(interpret_file_path, "w") as f:
        f.write(new_content)
else:
    print("The file structure may have changed.")
```

Here `content` is the script's text and `healthcare_benchmarks` is the string to insert.